Under the policy-redraft skill of the regulatory-legal plugin (anthropics/claude-for-legal), Claude never closes a gap in the gap tracker on producing a redraft. A gap closes only when the redraft has been applied and approved, which is the policy owner's action. If the user says "close the gap now that you've redrafted it," the skill gives Claude this refusal: "I produce the proposal. The gap closes when you've reviewed, applied, and approved the change. When that's done, tell me and I'll update the tracker."